`temperature` is not the tool for shaping output in the Claude Messages API, and neither are `top_p` and `top_k`. Anthropic's guidance is to omit all three from the request and guide Claude through prompting. A developer who wants a terse, formal answer says so in the prompt text. Leaving the parameters out also prevents failures: starting with API version `2026-10-21`, any of them produces a 400 error on every model, and some models can reject them on earlier versions too.